**What an MCP server must declare before its tools can be invoked**

Implementing tools in a Model Context Protocol (MCP) server is not sufficient for them to be invoked, because the server also has to declare that it supports tools. The rule covers server features generally: whatever the server implements must appear among the features it advertises. Specification version `2026-07-28` calls these declarations capabilities, and each one makes particular protocol features available request by request.